**Claude Fable 5.1 and existing Claude Fable 5 prompts**

Claude Fable 5.1 should perform well on prompts written for Claude Fable 5, with no changes required. A handful of behaviors do differ between the two models, and these are where a prompt adjustment can help. They include effort levels, user-facing progress updates during tool use, batching of independent tool calls in agent loops, and formatting in chat. The practical approach is symptom-driven: run the existing prompt on Claude Fable 5.1, note what looks different, and address that specific behavior.